A transcript, in the claude-api skill's full eval viewer, is the rendered conversation for one eval example, found in the Transcripts tab. When its trace is formatted correctly, three things are visible. The system prompt is a collapsible card. User turns and assistant turns appear as distinct bubbles. Any tool call, and any tool result, gets a card of its own instead of appearing as raw JSON in a text bubble.